**When to choose domain-specific organization for a Skill**

"Domain-specific organization" fits an Agent Skill whose subject matter spans several domains, such as finance, sales and marketing data. The author separates the content by domain instead of keeping it together, so Claude can avoid loading context that has nothing to do with the request. A user who asks about sales metrics leads Claude to the sales-related schemas alone, and the finance and marketing data remain unread. The two benefits are low token usage and a focused context.